**Questions and answers on the Sana from Workday connector for Claude**

*What is it?*
Sana from Workday is a Claude marketplace plugin that connects Claude to Sana. Through it, Sana and other enabled agents can complete supported actions in Workday.

*Which agreements apply to its use?*
Two documents are named. The first is the customer's Universal Main Subscription Agreement, abbreviated UMSA. The second is the End-User License Agreement, found at https://www.workday.com/en-us/legal/end-user-agreement.html. Use of the connector is subject to both.

*How many tools does the connector list, and what are they called?*
It lists four. Their names are `send_query_to_workday_plugin`, `send_action_to_workday_plugin`, `send_a2ui_action_to_workday_plugin` and `get_workday_plugin_run_status`.

*What happens when Workday adds an agent?*
Admins can make the added agent available in Claude, and they do so through the Sana from Workday connector that is already in place.

*Who takes the step of making an added agent available in Claude?*
The listing assigns that step to admins. Workday adds the agents, and admins can then bring them into Claude through the existing connector.

*Does every organization get the same capabilities?*
The listing does not promise that. It says that available capabilities depend on the organization's entitlements and configuration, so these two factors determine what a given organization can do through the connector.